**VPC requirements for Claude apps gateway on AWS**

The AWS example deployment of Claude apps gateway, the private HTTPS endpoint for Claude Code sessions, needs an existing VPC with two properties. First, it has at least two private subnets in different Availability Zones (AZs), since the internal load balancer requires subnets in two AZs. Second, it has outbound internet access through a NAT gateway, since Claude apps gateway needs egress to Amazon Bedrock and to your identity provider.